Sending one question to the Claude API from C# takes two steps with the Anthropic SDK: build a parameter object, then await the call that sends it. The object below carries the model ID `claude-opus-5-6`, a token limit of 16000 and one user message. The request types come from `Anthropic.Models.Messages`; the object is a `MessageCreateParams`, and `client.Messages.Create` is the method that takes it.

```csharp
using Anthropic;
using Anthropic.Models.Messages;

AnthropicClient client = new();

var parameters = new MessageCreateParams
{
    Model = "claude-opus-5-6",
    MaxTokens = 16000,
    Messages = [new UserMessageParam { Content = "Name the longest river in Europe." }]
};
var response = await client.Messages.Create(parameters);
```